A hotel group's developer is removing the workspace of a finished renovation from Claude Enterprise. The Compliance API's Delete project endpoint returned 409 because chats are still attached to this classic project. She tries to list them using only the project's ID, which is not enough.

The `project_ids[]` filter on List chats requires at least one `user_ids[]` value. The full sequence is:

1. Enumerate user IDs through List organization users.
2. List the project's chats.
3. Delete each chat, or move it out of the project from claude.ai.
4. Retry the project delete.

```
GET /v1/compliance/apps/chats?user_ids[]={user_id}&project_ids[]={project_id}
DELETE /v1/compliance/apps/chats/{claude_chat_id}
```

Listing needs the `read:compliance_user_data` scope and deleting needs `delete:compliance_user_data`, both on a Compliance Access Key. Chat deletion is permanent, so moving a chat out in claude.ai suits conversations the team still wants.